A mobile developer works in a time zone far from her teammates. Her small fixes wait overnight for a second approver, and her lead agrees that she could merge alone whenever Claude has reviewed the code and passed it.

In Claude Approvals, an `override` lists other verdicts for a rule, each under a condition. The starter policy's first rule in `.claude/approvals.yml` uses one:

```yaml
paths: ["**"]
verdict: { claude: comments, seats: 2 }
override:
  - { if: "claude/code_review = pass", verdict: { claude: approves, seats: 1 } }
```

Normally two people approve and Claude comments. While `claude/code_review` reads `pass`, one person is enough, that person can be the author, and Claude can approve. This takes effect once the policy is enforced, by deleting `mode: observe`. The starter policy's second rule still requires two people for files under a `.claude/` directory.